The new-look side menu in Claude for iOS is rolling out gradually to people who have Claude's new look (beta), iOS 26 or later and the latest app version. In it, projects added to a section appear with pins, and apps don't appear in sections. Touch and hold an item to move it up, down or into a section. Tap "View all" or "Show more" for older chats. Switching back to the old look on a computer turns the menu off.